**Troubleshooting: a Claude API agent with thinking uses more input than expected**

*Symptom.* An agent uses Claude's thinking (reasoning before an answer) together with tools. Its input grows from turn to turn by more than the visible text explains.

*Cause 1: the loop returns thinking.* Tool use and thinking operate together, and part of a tool loop is passing thinking blocks back to the API. Such an agent is able to reason between its tool calls and retain that reasoning across turns. Blocks that stay in the context are billed as input tokens.

*Cause 2: the summary understates the size.* An application may stream a thinking summary to the user, showing it on arrival with the answer after it. A retained block still counts at the length of the full thinking. Suppose Claude Opus 5.5 gets a 2,000-token prompt, thinks for 3,000 tokens and writes a 500-token answer. On the next turn, those 3,000 tokens come back as input with the prompt and the answer.

*Cause 3: the model changed.* Claude models differ in which earlier thinking blocks they keep, so check retention for the model now in use. Stripped or dropped blocks aren't billed.

*Why it matters beyond cost.* The context window is also affected, because thinking counts against it.

*Fixes.*
- Lower the effort level so that Claude thinks less often and for less time. Hard tasks can lose quality, so compare levels on your own prompts.
- Use prompt caching to bill earlier turns at the cache read rate, which differs by model.
- Apply thinking block clearing if the agent can do without its earlier reasoning. Expect cache misses from the first cleared block.
- Set a task budget to pace the loop. It is a target and not a cap.